To point an `ant` CLI worker at the right queue in self-hosted Claude Managed Agents (beta), tell it which environment to poll and give it the credential for that environment. The first value goes in `--environment-id` and the second in `--environment-key`:

```bash
ant beta:worker poll \
  --environment-id "<your environment ID>" \
  --environment-key "<your environment key>"
```

Each value can come from the worker host's environment instead, through `ANTHROPIC_ENVIRONMENT_ID` for the ID and `ANTHROPIC_ENVIRONMENT_KEY` for the key.